The reruns have finished, and a product manager for a hotel chain's guest assistant wants a plain answer: was the dip in one task real or noise?

Anthropic's single-agent-loop skill, part of the single-agent-loop-kit repository, sets out how Claude reports it. Claude first compares the two rerun variants, the extra runs of the old and new versions. It then reports each task over all of its reps on each side, counting the first run along with the new repetitions. After that it checks in again with a recommendation to keep, fix or revert, and the person makes the call.

The skill adds a caution: "More reps make a small effect less likely, not impossible." For that reason Claude states how many reps the answer rests on.